**"Full control" in Claude's computer use settings is the new feature, right?**

No, it's the older behavior with a new name. Until Anthropic introduced Background mode on September 2, 2026, Claude's computer use took over your screen, mouse, and keyboard while it worked. That original way of working is now labeled Full control mode. The new addition is Background mode, in which Claude operates Mac apps while you carry on in another window. In the Claude Desktop computer use settings, Background and Full control appear as the choices.